`onTranscriptReceived` and `onMeetingEnded` carry the analysis logic of the AI Meeting Assistant in the Zoom plugin's Meeting SDK Linux guide. The first appends "speaker: text" lines to `meeting_context` and, every 30 seconds, asks the AI client to analyze it, storing the result in `meeting_insights`. The second summarizes context and insights, saves the summary to a database and emails it to participants.

```cpp
meeting_context += speaker + ": " + text + "\n";

// Every 30 seconds, analyze with AI
if (should_analyze()) {
    std::string analysis = ai_client.analyze(meeting_context, {
        "extract_action_items",
        "detect_decisions",
        "identify_blockers"
    });
    meeting_insights.push_back(analysis);
}
```